**One flaky install in my setup script breaks my Claude Code cloud session. Isn't a failed command just ignored?**

A failure matters when it makes the script exit non-zero. The setup script, which is the Bash script that runs before Claude Code launches in a cloud environment, must exit zero. Otherwise the session either fails to start or starts without whatever the script failed to install.

For commands that aren't critical, append `|| true` so that an intermittent install failure doesn't fail the whole script:

```bash
#!/bin/bash
apt update && apt install -y shellcheck || true
```

Reserve this for non-critical commands, meaning tools the session can work without, since the package will be absent whenever that install fails.